Sofia runs release engineering, and one routine action that her team is comfortable with keeps getting flagged or stopped when Claude attempts it from their Slack channel. She wants that action cleared in advance.

Claude Tag, which is Claude working in a team's Slack channels, has a permission checker that can flag or halt actions. Auto mode allow rules pre-approve specific ones. They are written as plain sentences, and they sit on the Advanced tab of a scope's admin page, a scope being the Slack root, a workspace or a channel.

Placement matters because the rules are inherited downward: one written on a workspace also reaches the channels beneath it. Sofia's administrator therefore puts the rule on the release channel's page and words it narrowly, covering only the action the team means to approve.